`slack_channel_enabled` is a `400` code that the Claude Tag API (beta, Claude Enterprise only) returns on an attempt to remove a channel whose own or inherited setting turns Claude on. The message gives the order of steps:

```text
id: Claude is on in this channel; set `enabled` to false on the channel and then remove it
```

Turn Claude off in the channel, and then remove the channel.